The Learning Output Style plugin for Claude Code activates a learning mode that changes how solutions get written. With the plugin active, the session pauses at meaningful decision points and asks the user to write 5-10 lines of code. This request takes the place of a complete solution, so the user writes that part of the implementation.